Messages sent to a houseplant care app range from "how often do I water a fern?" to long accounts of yellowing leaves, repotting history and light levels. The Java backend counts words to guess which messages deserve careful reasoning from Claude, and the guess is often wrong.

The Claude API's adaptive thinking replaces that word counter. In this mode Claude itself decides, dynamically, when to think and how much. It is the recommended thinking mode for Claude 4.6+ models: Fable and Mythos 5, 5.1 and 5.2, Opus 4.6 and later, and Sonnet 4.6 and later. Models older than these use a fixed thinking budget instead.

With the Java SDK, one configuration serves every message:

```java
MessageCreateParams params = MessageCreateParams.builder()
    .model("claude-opus-5-6")
    .maxTokens(16000L)
    .thinking(ThinkingConfigAdaptive.builder().build())
    .addUserMessage("Why are my fern's lower leaves turning yellow?")
    .build();
```